**`vault_ids` on a Claude Managed Agents session**

`vault_ids` is an array of strings on the session object that Create Session (`POST /v1/sessions`) returns in the Claude Managed Agents beta. It lists the IDs of the vaults that were attached to the session at creation. When no vaults were supplied, the array is empty. The documented response shows a session with one vault:

```json
"vault_ids": [
  "vlt_011CZkZDLs7fYzm1hXNPeRjv"
]
```